**The struck-out `includeContext` error rule in SEP-1577**

SEP-1577, a Model Context Protocol (MCP) proposal created on 2025-09-30, contains one rule that was struck out. It said that `sampling/createMessage` MUST throw an error when `includeContext` is `"thisServer"` or `"allServers"` but `clientCapabilities.sampling.context` is missing. Because of the strikethrough, the final SEP doesn't require that error. For requirements in force now, the current MCP specification and its changelog are the reference.